A student teacher receives her first generated packet the night before an observed lesson. The plan looks fine, but the worksheet feels off, and she is unsure whether she can push back on one piece.

She should get an explicit opening. Anthropic's `k12-lesson-plan-creation` skill, one of the skills included with Claude for Teachers, requires the closing message of every output turn to ask whether the teacher is satisfied with every artifact produced or wants changes. An artifact here means each document the skill made, so the question covers the whole set and not only the plan. The skill's example is: "Take a look at the lesson plan, student materials, and observation template — anything you'd like me to adjust?" Its instruction to Claude is blunt: "Do not skip the ask." The question comes after any offer to print equipment and before the suggested next steps.